**Q: I added `cache_control` to my Claude API calls and the answers look the same as before. How can I tell whether anything is being cached?**

Look at the `usage` field in the response; in Python, `print(response.usage)` shows it. Three numbers matter for prompt caching:

- `cache_creation_input_tokens`: tokens written to the cache
- `cache_read_input_tokens`: tokens read from the cache
- `input_tokens`: only the tokens after the `cache_control` marker

When caching works, the first request shows a write and later ones show reads. With a 3,010-token cached prefix (the text up to and including the marked block), the first question might report 3,010 written, 0 read and 9 input tokens. The second might report 0 written, 3,010 read and 12 input tokens.